An example file and the instruction "flag anything you're not confident about" are two ways to improve a draft from Claude Cowork, such as a cloud cost-anomaly report. Drop an example you like into the working folder, and Claude matches your structure and voice. Add the quoted instruction to your prompt, and you know where to look first when you review the draft.